`baa_confirmation_required` signals a change of tool. A company may get it back from the Claude Platform Admin API after asking to create a workspace with Enterprise Frontier Safeguards (EFS) on. The response to it is to create that workspace in the Claude Console: follow **Create workspace** on the Workspaces page, then select **Enterprise Frontier Safeguards**, the company's bucket for both storage settings, and its key if it has one to use.